Siobhan works in recruiting and has two wishes. She'd like Claude to come equipped for her line of work, and she'd like to stop relying on a Monday phone alarm that reminds her to request the same pipeline summary. Claude Cowork, where Claude works through the steps toward an outcome she describes, has a separate feature for each. Installing plugins adds skills and connectors suited to her role, which answers the first wish. Scheduling a recurring task makes that task run on a cadence, which replaces the alarm. The two do different jobs: plugins extend what Cowork has to work with, while scheduling determines when a task repeats.